**Updating vendored code in the Anthropic Python SDK**

To change code that the Anthropic Python SDK has copied in from upstream, a contributor takes a fresh copy from upstream instead of editing the files in place. A new copy must not lose the local changes made earlier, so the contributor reads the list of them in the package's `NOTICE.md` and carries them over. This rule comes from the CLAUDE.md of anthropic-sdk-python and covers the directory `src/anthropic/_vendor/`.